**Clearing away the extra container after an MCP tunnel switch fails**

Two things need doing when the added tunnel client doesn't come up during a Docker Compose connect token replacement in Claude Enterprise: learn the cause, then get rid of the container. The switch recorded both containers in shell variables:

```bash
OLD=$(docker compose ps -aq tunnel-client)
docker compose up -d --no-deps --no-recreate --scale tunnel-client=2 tunnel-client
NEW=$(docker compose ps -aq tunnel-client | grep -v "$OLD")
```

Working in that same shell, where the variable still exists, show the cause with `docker logs "$NEW"`. Once you have read it, finish with `docker rm -f "$NEW"`.